# Test plan for a Managed Agents event handler

These cases check an application's handling of the Claude Managed Agents (beta) session stream. Each names the input and the behavior that passes.

**Case 1: custom tool call.** Given an allowed `agent.custom_tool_use`, the handler replies with `user.custom_tool_result`. Given an agent, MCP, or custom tool call for which a permission policy requires confirmation, it sends `user.tool_confirmation` to approve or deny.

**Case 2: missing evaluation.** Feed `agent.tool_use` (a prebuilt tool such as bash) and `agent.mcp_tool_use` (an MCP server tool), each with `evaluated_permission` and without `evaluation`. The handler must not fail, since `evaluation` is only usually present. A C# or Go handler reads `EvaluatedPermission`, and a Java or PHP handler reads `evaluatedPermission`. Results are expected as `agent.tool_result` and `agent.mcp_tool_result`.

**Case 3: withheld content.** Agent message content includes `{"type": "redacted"}`, a placeholder with no other fields for content withheld by Anthropic model policy. The handler renders a placeholder and never places the block in a user event, which the API would reject with a 400 error.

**Case 4: partial update.** A `session.updated` event holds only the fields that changed. Other cached fields keep their values, and the change is treated as effective from the next turn.

**Case 5: deletion.** After `session.deleted`, any active stream ends and the session emits nothing more, so the handler stops waiting.

**Case 6: message direction.** In a multiagent session, direction is relative to the thread carrying the event. On the primary thread, `agent.thread_message_sent` is labeled as a task or follow-up going to another agent, and `agent.thread_message_received` as a report or question coming from one.